**Checking on a quiet Claude Tag thread**

When Claude has gone quiet in a Slack thread, you can ask about its progress without disturbing the task. The answer arrives as a note visible to you alone, covering whether work continues and how long it has been running. Should it report a disconnection, restarting is unnecessary: a new @-mention in the thread makes Claude resume from where it stopped. In Claude Tag, send this in the same thread:

```
@Claude !status
```